**Mid-session join in the Zoom Video SDK for Web**

A mid-session join, where a user enters a Zoom Video SDK for Web session that already has participants, does not cause those participants' videos to render automatically. The app has to do the work manually: get every user from `client.getAllUser()`, iterate over the list, and attach their video. The method for attaching is the media stream's `attachVideo()`, and the deprecated `renderVideo()` should not be used.

```javascript
const users = client.getAllUser();
// inside the loop over users:
const element = await stream.attachVideo(user.userId, VideoQuality.Video_360P);
```